The social studies reference of the `k12-lesson-differentiation` skill, in Anthropic's anthropics/k12-teacher-skills repository, tells Claude to anchor a lesson to the teacher's state. If the teacher names a state, or one was established earlier in the conversation, that state's standards framework becomes the primary content scope reference. Its examples are the California HSS Framework, Texas TEKS and New York Passport to Social Studies. When no state is named and none can be inferred, Claude is told to ask.